A graduate student has spent an afternoon in one long Claude Code session reworking a data-cleaning script. When she scrolls back to find an earlier explanation, parts of the screen are empty, as though several messages had vanished.

She is using Claude Code's fullscreen rendering, which relies on virtual scrolling. When scrolling in fullscreen mode leaves blank regions in the places where messages belong, the fix is the environment variable `CLAUDE_CODE_DISABLE_VIRTUAL_SCROLL`. With the value `1`, Claude Code switches virtual scrolling off and draws every message in the transcript.

On her Linux laptop she sets it before launching:

```bash
export CLAUDE_CODE_DISABLE_VIRTUAL_SCROLL=1
claude
```

A variable exported this way lasts only for that terminal session. To keep it for every session, she adds the same `export` line to `~/.bashrc`.